Picture a coding assistant that uses both a text editor tool and web search, where old editor output can be discarded but search results should remain in context. Listing the tool's name, as in `["web_search"]`, keeps it out of the clearing. The option that holds this list is `exclude_tools`, part of the `clear_tool_uses_20250919` strategy in the Claude API's context editing beta (header `context-management-2025-06-27`).

```python
"exclude_tools": ["web_search"]
```